Rashid, a property manager, received a web address from a software vendor who said it would let Claude work with their system. He searched Claude's catalog for the vendor's name, found nothing, and concluded he had to wait for a listing.

He doesn't have to wait. The Claude Connectors Directory is a catalog, and being listed in it is optional. Directory connectors and custom connectors, the ones users add themselves, run on the same technology. Anyone who has a connector's URL can add it as a custom connector, whether or not it appears in the directory. Rashid can add the vendor's URL that way. The result is a Custom connector that Anthropic hasn't reviewed, so he should do this only if he trusts the vendor, who controls the tools and can change them at any time.